**Q: Where does payroll-prep define how to handle a shift that runs past midnight? I'm guessing it's in the anomaly rules reference file.**

Your guess is right. In the payroll-prep skill of Anthropic's small-business plugin (repository anthropics/knowledge-work-plugins), the file `reference/anomaly_rules.md` covers the edge cases in calculating hours. Shifts crossing midnight are one of them, along with pay rates that change mid-week and days split across multiple jobs. The same file has a second role: it holds the full anomaly check, the list of tests Claude runs against the timesheets so that anything that looks wrong can be flagged to the owner before the payroll run is approved.